**Counting on the old pods as a safety net**

An engineer at a podcast network edits the rule that says where her cluster's pods may connect. She reasons that a typo is low risk: the new pods would fail their check, and the old ones would keep serving Claude's calls to the episode archive.

That reasoning doesn't hold for this kind of edit. On Kubernetes, when a Claude Enterprise MCP tunnel's egress policy (its rules for outbound connections) or any other `networkPolicy` value changes, the change reaches the pods that are already running immediately. A wrong egress rule cuts their connections before any rollout check takes place.

Watching `kubectl -n mcp-tunnel rollout status deployment/mcp-tunnel` therefore comes too late to prevent the damage. She needs to check the `networkPolicy` edit itself before deploying it, whether she uses Helm, Argo CD or `kubectl apply`.